After each quality run, a developer on a real-estate listing writer built on Claude sees her pull requests fill with transcripts and a regenerated HTML page. She has been unstaging those files by hand before every commit.

Her eval came from `/claude-api build-eval`, the claude-api skill command that builds a runnable eval and stores its artifacts under `.claude/hillclimb/<flow>/`. Some of those files are derived output and some are bulk output, and the recommended commit keeps both kinds out of the repo. Four `.gitignore` lines do the job:

```
**/traces/
report.html
state.json
trajectory/
```

The `**/traces/` pattern covers the run transcripts, and `report.html` is the report, which a builder script regenerates. With these lines added, she commits the runner, the inputs, the grader and the remainder of `.claude/hillclimb/<flow>/` without manual cleanup.